**Continuing with an idea that MCP's Core Maintainers declined**

When the Core Maintainers of the Model Context Protocol (MCP) decline a proposal, the idea behind it can still return. One way is to rework the same Specification Enhancement Proposal (SEP) using the feedback that was recorded, then submit it again. The other is to respond with a competing SEP. Both options are available for a SEP whose status is `rejected`, a status that the sponsor sets after the Core Maintainer decision.